One `else` branch in a ski-rental app executes any agent request that isn't waiting for sign-off. Another line writes back "not permitted" to blocked ones. A tester wonders what happens when the status is something unexpected.

Claude Managed Agents (beta) gives each `BetaManagedAgentsAgentCustomToolUseEvent`, a call to a tool the app itself runs, a permission read with `e.EvaluatedPermission?.Raw()`. In a C# client, `"allow"` means run the tool right away. `"deny"` needs no reply, since the server answers a denied call. `"ask"` goes through approval. Any other value should halt the client with an error and leave the tool unexecuted.

```csharp
string? permission = e.EvaluatedPermission?.Raw();
// for a custom tool call:
if (permission == "allow") await Run(call);
else if (permission == "ask") { /* approve, confirm, run after the echo */ }
else if (permission != "deny")
    throw new InvalidOperationException($"Not running {call.ID}: its permission is '{permission}'");
```

`Run` is the app's helper that executes the tool and sends its result.